**Q: Our integration test updates a Claude workspace's rate limit, immediately lists the workspace's limits, and sometimes sees the old number. Did the write get lost?**

Seeing the old number doesn't mean the write was lost. In the Rate Limits API, a workspace list request made right after an update may not show the change yet. The update's own response does include your changes, so assert on that. In Python:

```python
import anthropic

client = anthropic.Anthropic()

entry = client.organization.workspaces.rate_limits.update(
    "rlt_01NwFawrTvAijwqn8AjKVBPS",
    workspace_id="wrkspc_01JwQvzr7rXLA5AGx3HKfFUJ",
    limits=[{"type": "requests_per_minute", "value": 2000}],
)

for limit in entry.limits:
    print(f"{limit.type}: {limit.value}")
```

The returned `limits` lists the group's workspace overrides after the change. Enforcement has its own delay: changes take effect within about an hour.